Having forgotten to type any instruction, Bilal launched a sample Claude agent inside his bike-share dispatch project and wondered what it had been told to do. The answer is in the main block of Claude Platform's Python orchestration mode example, which falls back to a default prompt when no command-line argument is given:

```python
task = (
    sys.argv[1]
    if len(sys.argv) > 1
    else "Explore the current directory, then give a thorough review: what it does, "
    "code-quality issues, and concrete improvements."
)
agent = ModeAgent(MODEL)
print(agent.turn(task))
```

`ModeAgent` is the example's agent loop, and `MODEL` is `"claude-opus-5-6"`. The constructor defaults to `mode_on=True`, so this turn runs with orchestration mode on, meaning substantive work fans out to parallel subagents by default. Bilal can pass his own task as the first argument. Either way, bash commands run unsandboxed and the fan-out multiplies token usage.